`continue: false` from a Claude Code `PreSkillShellCommand` hook (v2.1.332 or later) makes the whole skill invocation fail. The error reads `Operation stopped by hook: <stopReason>`.

```json
{
  "continue": false,
  "stopReason": "This skill is not available"
}
```

Not one of the skill's injected commands, the shell commands that run while it loads, gets executed. That holds even for commands earlier in the skill, since Claude Code gathers the hooks' answers before starting the first command.